`high` effort, along with the `xhigh` and `max` levels above it, makes Claude Fable 5.2 think before almost every reply. Effort is the parameter that controls thinking depth, and Claude Fable 5.2 supports five levels: `low`, `medium`, `high`, `xhigh`, and `max`. Because `high` is the API default for this model, the behavior applies to requests that leave effort at its default.